**Rewriting a Ruby Claude API client in Python or TypeScript**

During such a rewrite, the per-status exception names can be carried over unchanged, because the three Anthropic SDKs agree on them. What must be replaced is the prefix: Ruby's `Anthropic::Errors::` becomes lowercase `anthropic.` in Python and capitalized `Anthropic.` in TypeScript. A rejected key (401) is `AuthenticationError` in all three, a disallowed action (403) is `PermissionDeniedError`, an invalid request (400) is `BadRequestError`, a 404 is `NotFoundError` and a 422 is `UnprocessableEntityError`. Rate limiting (429) raises `RateLimitError`, statuses from 500 up raise `InternalServerError`, and network trouble raises `APIConnectionError`.